A Google Drive, M365, Notion or Dropbox account connected to a session does not automatically belong to the business owner in that session. Anthropic's Small Business plugin treats such a document store as not the owner's by default, and turns that principle into four rules shared across the plugin. Those rules are written in `tenant-scope.md`, found at `small-business/shared/tenant-scope.md` in the `anthropics/knowledge-work-plugins` repository on GitHub.